datapack-builder and cim-builder are two skills in the Deal Materials category of Anthropic's Investment Banking Plugin, part of the anthropics/financial-services repository. Both involve the CIM, or Confidential Information Memorandum, but in different roles. cim-builder drafts CIMs as its output. datapack-builder uses CIMs and filings as its inputs and builds data packs from them.